**Trying an MCP server's skills in a Claude chat**

To see a skill work in a chat, the developer registers the MCP server as a custom connector and opens a new chat of a kind that loads skills. Not all chats do: those without a supported model, and most with **Auto** selected in the model picker, are among the exceptions. The developer asks Claude to use the skill and allows it should Claude ask. On the server side, the request to watch for is `skills/get`.